**Anti-pattern catalog: keep-tail compaction on Claude Haiku 5.5**

Keep-tail compaction summarizes old turns on the client and replays recent ones verbatim. Claude Haiku 5.5 has preserved thinking, so each `thinking` block is bound to the history before it, and the summary has just replaced that history.

**The Full Tail.** Retained turns go out with their reasoning attached. *Remedy:* remove the `thinking` and `redacted_thinking` blocks from those turns and leave text and tool calls alone. A rolling keep-last-N scheme loses this reasoning at every compaction. Measure that loss against `drop_block`, the setting under which the API drops the reasoning after an edit point instead of failing the request.

**The Forgetful Strip.** The decision to strip lives in process memory, and a restart sends different bytes. *Remedy:* derive it from the stored compacted transcript with a fixed rule, namely that any assistant turn older than the compaction boundary is sent without thinking. If the harness rebuilds transcripts from a store that retains the thinking, record a marker there so the rebuild gives the same result.

**The Resurrection.** A stripped block comes back, whether through a forgetful rebuild or because someone wants the old reasoning again. All thinking produced during its absence becomes invalid. *Remedy:* treat every removal as final.

**The Interrupted Round.** A size trigger fires between a `tool_use` and its `tool_result`. The assistant turn that issued the call has to be returned with its thinking untouched, which a compaction at that moment would violate. *Remedy:* postpone compaction until the result is in the history.